`getSharePrivilege()` and `isShareLocked()` are the checks that an app built on the Zoom Video SDK for Web should run before it attempts a screen share. This advice comes from the screen share guide of the Zoom plugin in the anthropics/knowledge-work-plugins repository. A share privilege is the host-controlled setting for who may share: `SharePrivilege.Unlocked` lets anyone share, `SharePrivilege.Locked` allows only the host, and `SharePrivilege.OneParticipant` allows one sharer at a time.

```javascript
const stream = client.getMediaStream();

// Get current privilege
const privilege = stream.getSharePrivilege();
```